Before approving a sprint, the founder of a ski-resort concierge app wants a promise: "two seconds faster, guaranteed." The developer plans to trim the Claude API prompt and cache what remains. General guidance also seems to favor one approach while a specific tuning method points to another.

No figure can be promised ahead of time. For any latency lever, only the direction of the effect is known in advance; fewer uncached input tokens, for instance, mean a shorter time to first token. The number of seconds depends on the model, the workload, traffic load, time of day and the network. The developer can rank the planned changes as largest, medium or small, then measure them on the app's own requests.

Where general advice and a specific method disagree, the developer should state the disagreement openly and let the eval on the concierge workload settle it.